Asking Claude a single question from a terminal takes one cURL command against the Claude Messages API. The question goes into an object with the role `user`, the model to answer it is named, and a token limit is given:

```bash
curl https://api.anthropic.com/v1/messages -H "Content-Type: application/json" -H "x-api-key: $ANTHROPIC_API_KEY" -H "anthropic-version: 2026-10-21" -d '{"model": "claude-opus-5-6", "max_tokens": 16000, "messages": [{"role": "user", "content": "What is the capital of France?"}]}'
```

Those three pieces are the body fields `messages` (an array of role/content objects), `model` (here `claude-opus-5-6`) and `max_tokens` (here 16000).